A ski-resort app shows a model picker in its admin panel. Snow reports must come back as fixed-shape JSON, so the developer wants the dropdown limited to models that can be held to a schema.

That capability is Claude's structured outputs: a raw JSON schema sent in `output_config.format`, which the response follows. These models support it:

- **Fable:** `claude-fable-5-2`, `claude-fable-5-1`, `claude-fable-5`
- **Mythos:** `claude-mythos-5-2`, `claude-mythos-5-1`, `claude-mythos-5`, `claude-mythos-preview`
- **Opus:** `claude-opus-5-6`, `claude-opus-5-5`, `claude-opus-5`, `claude-opus-4-8`, `claude-opus-4-7`, `claude-opus-4-6`, `claude-opus-4-5-20251101`
- **Sonnet:** `claude-sonnet-5-6`, `claude-sonnet-5-5`, `claude-sonnet-5`, `claude-sonnet-4-6`
- **Haiku:** `claude-haiku-5-5`, `claude-haiku-4-5-20251001`

She fills the dropdown from these twenty IDs and copies the selected one into the request's `model` field. Two of them, `claude-opus-4-5-20251101` and `claude-haiku-4-5-20251001`, carry a date suffix.